# Firewall review: runners and the self-hosted Agent Proxy

A team drafted these rules for Claude Code's self-hosted Agent Proxy (public beta) and the self-hosted runners whose sessions send traffic through it.

```text
runner  outbound  allow proxy:8443, DNS, Anthropic API:443
runner  inbound   allow 8080 and SSH from anywhere
proxy   inbound   allow 8443 from anywhere; IPv6 unfiltered
proxy   outbound  allow Anthropic API:443 only
```

**Runner outbound: too wide.** Allow the proxy only, apart from exceptions in the runner egress rule. For the runner's user or pod, block the internet, internal hosts, DNS, and cloud metadata. Block the Anthropic API as well, since the proxy carries those calls. It stays open only for runners that register directly or during a proxy rollback.

**Runner inbound: restrict the sources.** The health port (8080 unless `--health-port` is set) should accept probes and monitoring only. Add port 9464 for monitoring that scrapes session metrics at capacity 1. On a VM, allow SSH if you need it, only from the network you connect from.

**Proxy inbound: restrict and cover IPv6.** The listener, 8443 in the examples, should take connections only from the runners' network or a TLS terminator in front of the proxy. SSH on a VM comes only from your network. Apart from the optional health listener, block everything else over both IPv4 and IPv6.

**Proxy outbound: too narrow.** Outbound access is open except for internal ranges that sessions don't need, which you block. If you prefer an allowlist, keep the Anthropic API on 443 and add every host and port sessions call (Anthropic hosts allowed by default included), DNS, OS update mirrors, `claude.ai`, `downloads.claude.ai`, and any cloud services the proxy uses.